**Q: Drawing came in with no rev, and the buyer says engineering might still change something. What does customer-inquiry-intake do with that?**

Both items go into the missing register, the list of things an RFQ never stated, and both become questions to the customer. The customer-inquiry-intake skill in Anthropic's Claude for Manufacturing plugin names these as two drawing facts that always reach that register. The first is a drawing or part with no revision stated: a quote must say which revision it is priced to, and nobody can say that yet. The second is a change the customer mentions as pending, such as "engineering may change the port thread". That is recorded as a risk to the revision being quoted, with the customer's own words as its source.